A developer building an internal help bot for a logistics company notices uneven answer sizes on Claude Opus 4.8. "Which dock handles refrigerated freight?" gets one line, while "How should we rethink our holiday staffing?" gets several screens of text that overflow the chat widget.

This is how Claude Opus 4.8 is expected to behave. The model doesn't default to a fixed verbosity. It estimates how complex the task is and sizes the response to match, which usually produces shorter replies for simple lookups and much longer ones for open-ended analysis. The dock question is a lookup, and the staffing question invites analysis.

When a product depends on a particular output style or length, as this small widget does, the prompt might need tuning. The developer should state the desired length and style in the prompt so that Claude Opus 4.8 isn't working from its own complexity estimate alone.